Each quarter, a finance partner for an engineering group sees the AI bill and cannot tell what the spending produced. Smartsheet approached the same gap with measurement. Alongside its Claude deployment, the company built dedicated reporting that ties token consumption, the measure of its AI use, directly to engineering output. Drew Garner, Smartsheet's SVP of AI & Data Platform, described it this way: "We built dedicated reporting that links token usage to code written, PRs merged, and code deployed—the full cycle." PRs are pull requests. The reporting follows work through three stages, from writing to merging to deployment. Garner also gave its purpose: it is how Smartsheet surfaces which patterns are working and shares them across the organization.